**Does what we type end up training the model?**

A marketing manager named Sofia has been swapping product names for placeholders before she pastes campaign drafts into Claude. Her company recently moved to Claude Enterprise, and at the kickoff meeting she asks the administrator whether her drafts become training material.

The administrator can answer directly: in Claude Enterprise, an organization's data is not used to train Claude models by default. When passing this on, he should keep the words "by default," because they are part of the statement.

Training is a different matter from retention. Conversations in Claude Enterprise are retained according to the organization's own policy. If Sofia or the IT team want more on security, the details are available at the Anthropic Trust Center and in the Enterprise Plan Overview.